**Credentials tab presets in Claude Tag access bundles**

The Credentials tab of an access bundle, found in Claude Tag admin settings, gained presets in Claude Code 2.1.275 (September 17, 2026) for Amazon CloudWatch, CloudWatch Logs, Amazon SNS, Google Cloud Monitoring and Cloud Logging. Claude Tag also added Datadog presets for four sites: US3, AP1, AP2 and US1-FED. One restriction came with this: new Datadog connections were limited to Datadog's read and query API routes.